The lead engineer at a security startup wants to sell a product on Claude in which customers steer the model themselves and read everything it returns. He asks whether he can apply to Anthropic to offer it.

When Anthropic opened constrained product applications in the Cyber Verification Program (CVP), the answer was not yet. The Claude changelog entry stated: "Applications for unconstrained products aren't available yet." The applications that had opened covered constrained products only, meaning something built for defensive security work whose customers can't direct the model or see its raw output. His design lets customers do both, so it falls outside that definition. The route open to him at that point was to build a product that met the constrained definition and apply for Defense Access, with data retention required.